`send-invoice`, one of the skills in the Invoices & Payments for GoHighLevel plugin by MakeBox, turns a plain request into a single invoice. It lays out the customer, the invoice lines, the total and the due date so the user can check them. After the user approves, it sends the invoice from GoHighLevel by email or SMS. Its description says to use it when someone says invoice, bill or charge.